**Checklist: evaluating Claude Sonnet 3.5 for a tool-using app in mid-July 2024**

A travel startup that weighed Claude Sonnet 3.5 for a booking assistant in mid-July 2024 could have worked through these checks, each backed by a recent Claude Platform release.

- [ ] **Confirm that the model and tool use exist where the app runs.** Two announcements covered the Claude API, Amazon Bedrock and Vertex AI equally. Tool use had been out of beta on all three since May 30, 2024, and Claude Sonnet 3.5 had been offered on all three since June 20, 2024.

- [ ] **Get test cases for the booking prompt.** As of July 9, 2024, the Developer Console could generate test cases for a prompt automatically, with Claude doing the generating.

- [ ] **Choose between prompt drafts.** The output comparison mode, also added to the Developer Console on July 9, 2024, showed the outputs from different prompts side by side. A terse draft and a detailed draft could be judged on one view.

- [ ] **Read what the API calls cost.** The Usage and Cost tabs, new in the Developer Console on June 27, 2024, reported API usage and billing by dollar amount, token count and API key. A separate key for the trial would make its share easy to pick out.

- [ ] **Look up the rate limits before a larger run.** The Rate Limits tab, released on June 27, 2024 with the other two tabs, showed the current API rate limits.

The first check rests on announcements that named three platforms. The remaining four rest on announcements about the Developer Console.